**Q: Plain chat in Claude Desktop, nothing extra. Can a Claude for Government admin set that up?**

Choose **Chat only** in the **Claude Desktop home** setting on the Config pages. Claude for Government release 2026.10.21.1 added this choice, which gives members Chat without Advanced file analysis or Cowork. The app version matters for what members see: with **Chat only** selected, the new home screen shows on Claude Desktop 2.2553.0 or later. Check the version that your members run if they don't see that home screen after you save.